**Telling the proxy where a token lives**

A platform engineer at a logistics company runs Claude Code's self-hosted Agent Proxy. She wants the credential on claude.ai to hold only a pointer while the token stays on the proxy's side. Her first draft pastes the token straight into the YAML.

A secret reference fits: claude.ai stores `secret:<id>`, and the id names an entry in the proxy's secrets file. That entry's `material` field says where the value comes from:

- `file:<path>`
- `env:<NAME>`
- On AWS, `aws-secretsmanager:<arn-or-name>`
- On Google Cloud, `gcp-secretmanager:projects/<project>/secrets/<secret>/versions/<version>`

She should not write `inline:`, because it puts the value in the secrets file itself. She moves the token into its own file and points to it:

```yaml
example-api-token:
  material: file:/etc/agent-proxy/secrets/example-api-token
  allowed_hosts: [api.example.com]
```